**Q: The daily-brief agent runs GitHub tools without asking for approval. What stops a malicious pull request description from making it push something?**

The token does. The security notes of the daily-brief Managed Agents quickstart (anthropics/claude-quickstarts) start from the premise that the agent reads text other people wrote and that any of it can try to steer the agent. On GitHub, the control is the read-only token: a planted instruction cannot write to a repository, even though every GitHub tool runs without approval. For that reason the setup asks for a fine-grained personal access token with Contents: read and Pull requests: read, and tells you to keep it read-only.